A help-desk vendor uses Claude in Microsoft Foundry, with a deployment hosted on Anthropic, to draft ticket replies for the companies that subscribe. A developer wants to register each subscriber so that requests can be attributed to it, and she looks for a way to do so through the Foundry resource.

The mechanism is user profiles, which give each end customer an ID for requests to carry. She can't create them through Foundry, because the `/v1/user_profiles` endpoints are not available on Microsoft Foundry. For deployments hosted on Anthropic, profiles are created in an organization on the Claude API.

That organization's credentials are only for managing profiles, and the reply-drafting requests keep using Foundry credentials. If the vendor also serves end customers on the Claude API, it creates every profile in the organization that serves them there, so each subscriber has one profile and one ID.